**Quick sanity check before I configure thinking clearing on the Claude API: one assistant turn equals one thinking block, right?**

That isn't a safe assumption. A single assistant conversation turn can include multiple content blocks, which happens when Claude uses tools, for example. One turn can also hold multiple thinking blocks, as with interleaved thinking.

The distinction matters when you reason about `clear_thinking_20251015`, the context editing strategy (beta, header `context-management-2025-06-27`) that manages `thinking` blocks from earlier assistant turns. The number of turns and the number of thinking blocks in a conversation can differ. When a default is described as keeping thinking only for the turn in progress, as on Claude Haiku 4.5, that one turn may contain several thinking blocks.